The maintainer of a product-review classifier for an online shop hears that Claude Haiku 5.5 splits text into tokens differently from Claude Haiku 4.5. He blocks out a week to rewrite request building and response parsing because of it.

The tokenizer alone doesn't call for that rewrite. On the Claude API, the shape of requests and responses doesn't depend on the tokenizer. What shifts is anything measured or budgeted in tokens, since the same text yields approximately 30 percent more of them on Claude Haiku 5.5. His time belongs on the numbers: prompt sizes, `max_tokens` values and cost estimates.

Other Claude Haiku 5.5 changes, separate from tokenization, do touch code. For example, adaptive thinking is on by default, so a response can start with `thinking` blocks, and his parser should select content blocks by their `type` field instead of by position.